**Q: I only fixed a tiny typo in my system prompt. Surely the cache is smart enough to treat it as the same prompt?**

It is not. The prompt cache in the Claude API is extremely sensitive, and altering even a single character in your system prompt invalidates the entire cache for that component. The same rule covers tools: one changed character in your tool definitions throws out the whole cache for the tools.

After your typo fix, expect the response to show new `cache_creation_input_tokens`, the usage field that counts tokens written to the cache, as Claude stores the corrected prompt. Later requests that send the corrected text unchanged can read it back again. Caching rewards identical content, so it works best once your system prompt and tool schemas are stable.